A drone mapping company stitches aerial images on its own machine, using a Go worker that serves its agent's tool calls. The team wants the agent to keep answering pilots during long jobs, and it wants a say in how many jobs share the machine at once.

The first goal calls for async tools in Claude Managed Agents (beta), turned on at session creation by setting `AsyncTools` (the Go name for `async_tools`) to `{"type": "enabled"}`. A client that serves calls with `EnvironmentWorker` or the session tool runner must update to the latest version before using async tools.

For the second goal, both have an option for how many calls run at the same time. It is `MaxConcurrentCalls` in Go, `maxConcurrentCalls` in TypeScript, and `max_concurrent_calls` in its base form. The team updates the worker first and creates the new sessions afterward.